**Styling by function in the S&P Global tear-sheet skill**

The partner-built S&P Global plugin in the GitHub repository anthropics/financial-services includes a tear-sheet skill, which produces short company profiles as Word documents. Its SKILL.md describes the look of these documents twice. A prose part called Style Configuration sets out colors, fonts and spacing and serves as documentation. A block of JavaScript component functions is what the skill calls "the enforcement mechanism." Its instruction to Claude reads: "You MUST use these exact functions to create document elements. Do NOT write custom docx-js styling code." The functions are to be copied into the generated Node script and called there.

There are five of them, all written against the `docx` Node library (docx-js):

- `createHeaderBanner(companyName, leftFields, rightFields)`
- `createSectionHeader(text)`
- `createTable(headers, rows, options)`
- `createBulletList(items, style)`
- `createFooter(date)`

The code opens by loading the library and declaring shared constants for color and typeface:

```javascript
const docx = require("docx");

const COLORS = {
  PRIMARY: "1F3864",
  ACCENT: "2E75B6",
  TABLE_HEADER_FILL: "D6E4F0",
  TABLE_ALT_ROW: "F2F2F2",
  TABLE_BORDER: "CCCCCC",
  HEADER_TEXT: "FFFFFF",
  FOOTER_TEXT: "666666",
};

const FONT = "Arial";
```

Each color is a hexadecimal string without a leading hash. PRIMARY is the navy used for the banner and section titles, and ACCENT is an alternative table header fill. The three TABLE entries cover the standard header row, the alternating body rows and the borders. HEADER_TEXT is white and FOOTER_TEXT is gray. Every text run that the five functions create sets its font to `FONT`, so all of them render in Arial.